**Session logs of the Multi-Agent Research System demo**

The `logs/session_YYYYMMDD_HHMMSS/` folder is where the Multi-Agent Research System, the Python `research-agent` demo in `anthropics/claude-agent-sdk-demos`, writes its logs. It contains two files:

```
logs/
└── session_YYYYMMDD_HHMMSS/
    ├── transcript.txt      # Human-readable conversation
    └── tool_calls.jsonl    # Structured tool usage log
```

`transcript.txt` holds the conversation in a form meant for people, and `tool_calls.jsonl` holds a structured record of tool usage.